**Why the course chatbot keeps no documents on disk**

To stay simple and keep attention on Model Context Protocol (MCP) concepts, the CLI chatbot in Claude Academy's "Claude with Amazon Bedrock" course does not put its documents on disk. The documents are fake, and they span several types: markdown files, text files, spreadsheets and PDFs. Every one of them lives in memory, in the project component known as document storage.